**Resource boundaries in Anthropic's "Zero Trust for AI agents"**

A compromised agent can use the permissions it was legitimately granted to attack adjacent systems. Anthropic's guide "Zero Trust for AI agents" addresses this with resource boundaries, which are isolation mechanisms that prevent lateral movement and limit what such an agent can reach. It describes them at three tiers, each building on the one before.

The Foundation tier is identity-based isolation of agent workloads. Each workload receives a cryptographic identity, and each service accepts connections only from callers that are explicitly named. Unnecessary east-west traffic, meaning traffic between internal workloads, is blocked. Network segmentation remains in the design, but as a backstop rather than the primary boundary.

At the Enterprise tier, every agent gets its own sandboxed execution environment. Agents run in containers with restricted capabilities, on container runtimes like gVisor that provide additional filtering of system calls (syscalls). Mounted volumes and network access are limited. A sandbox constrains what a compromised agent can reach even within its own identity boundary. For that reason the guide says sandboxed execution "should be considered mandatory rather than aspirational" for agents that process web content, documents or any other untrusted input.

The Advanced tier is hardware isolation with confidential computing. Agents are deployed in hardware-isolated environments built on technologies like AMD SEV or Intel TDX, in microVM architectures that use lightweight hypervisors, and attestation verifies the integrity of the execution environment. According to the guide, hardware isolation ensures that not even the host operating system can inspect agent workloads or tamper with them.